Backoff alone cannot clear every 503 that calls itself temporary. On the Compliance API messages endpoint for local sessions, which run on users' machines, "Captured content is temporarily unavailable. Try again shortly." comes back for every page whose content cannot be decrypted, and it keeps coming back until decryption is possible again. That happens in organizations that use customer-managed encryption keys, for example after the key has been disabled, revoked or destroyed, or while it cannot be reached.